**Write tool and unread files on other models**

Claude Code's Write tool can overwrite an unread file when the model is not Claude Opus 4.6, Claude Haiku 4.5, or an older one. Two conditions apply: reading the file wouldn't need a permission prompt, and the Read tool is available. Claude might still need to read a file outside your working directories first. Some files require the read on every model, such as Jupyter notebooks and files Claude has read only partially with a `PARTIAL view` notice.